A spreadsheet assistant on Claude Opus 5.5 handles quick formatting requests and difficult formula debugging within one chat. Its developer wants to turn the model's exertion up or down at a specific point in the conversation, and wonders whether special access must be requested.

Per-message `effort` is the matching feature. The `effort` setting is placed in the `output_config` of a system message, so it can be set within the conversation. Claude Opus 5.5 supports it.

The feature is in beta on five platforms: the Claude API, Claude Platform on AWS, Amazon Bedrock, Vertex AI and Microsoft Foundry. Model coverage varies among them. The beta name is `mid-conversation-output-config-2026-07-01`. On the Claude API and on Google Cloud Vertex AI, any organization that sends this header can use it, so the spreadsheet developer on either platform only has to add the header and set `effort` in the system message's `output_config`.